A freelance developer built a recipe-scaling app on an individual Claude Console account. He now runs it from a few rented servers whose addresses change, and he wants a script to maintain the list of addresses allowed to call Claude.

The IP allowlist endpoints of the Admin API handle this. They are in beta and use the header `anthropic-beta: admin-ip-allowlist-2026-10-22`. They manage the list of an organization, and there is a step before any code: someone with an individual account in the Claude Console must first set up an organization.

After that, he gets a credential for the organization. An access token with the `org:admin` scope can read the list through `GET /v1/organizations/ip_allowlist`, and an access token is also what a Claude Console organization needs in order to replace the list through `POST /v1/organizations/ip_allowlist`.